EFS, short for Enterprise Frontier Safeguards, stores safety data in a bucket that a company serving Claude or its customer holds, and it is in beta for customer traffic. It applies to every request in a workspace that has it on. A customer who isn't eligible doesn't get EFS through the company. That customer's requests are sent through a separate workspace, one in which EFS is off.